**Where standing instructions go**

Hannah is building a helper for a garden center. She pastes "You advise home gardeners" at the top of every customer's first message, and the text clutters her chat logs.

What she wants is a system prompt, which gives Claude context and instructions such as a particular goal or role. In the Claude API, it goes in the top-level `system` parameter, beside `messages`. The value is optional and can be a string or an array of text blocks.

```json
{
  "system": "You advise home gardeners on seasonal planting.",
  "messages": [{"role": "user", "content": "When do I plant garlic?"}]
}
```

This fragment omits `model`, which the body also takes. The beta `POST /v1/messages/count_tokens` endpoint accepts `system` as well, so Hannah can send the same field when she counts a request's tokens without creating the Message.